**Which exception class covers which failure in anthropic-sdk-python**

A transport failure in Anthropic's Python SDK maps to `APIConnectionError` or `APITimeoutError`. Each status has its own subclass of `APIStatusError`, whose `.type` value is read from the body of the response. Code that wants a request handled by the retry policy raises `RetryableError` to opt in. At the root of the hierarchy sits `AnthropicError`, and the file that defines the hierarchy is `_exceptions.py`, according to the CLAUDE.md guide in the anthropics/anthropic-sdk-python repository.